**Why the switch to agent view is delayed**

A pause before a Claude Code session moves to the background is expected when a tool is still working. Claude Code holds the move for as much as roughly ten seconds, and for more than that if a permission prompt awaits you or a foreground subagent is active. After the move, the response carries on in the background session. To skip the wait, repeat the `←` keypress. Should you see `Backgrounding cancelled`, follow its instruction and retry `←`. Agent view, the screen that opens, is a research preview.